Halfway through a session, a board-game publisher's rules assistant starts quoting a rule that differs from the official text. The rulebook was attached as not writable, and the hosted version is unchanged. A shell command earlier in the session had edited the file.

In a Claude Managed Agents self-hosted sandbox, the SDK worker (`EnvironmentWorker`) downloads each memory store to `/mnt/memory/<store-name>/`. A `read_only` store is protected from upload, which is why the hosted rulebook stayed intact. It is not protected from local modification. `bash` can change the local copy, and later tool calls in that session read the changed version until the store next changes that memory.

When the agent must not alter even its local view, the publisher has two fixes: disable `bash` for that agent, or mount the store's path read-only in the container.